The Cognito Forms connector for Claude, which lets users create forms and manage form data from within Claude, comes with two conditions in its Claude marketplace listing. The first concerns plans: it is available on Pro, Team, and Enterprise plans. The second concerns permissions: setting up the connector requires Administrator access in the user's Cognito Forms organization.